Pinning an organization, selecting an `ant auth login` profile, passing a key or token, and setting a base URL all rely on Anthropic Terraform provider arguments that Claude Managed Agents on Amazon Bedrock doesn't offer. Under `platform = "bedrock"`, the account is named by `aws_account_id`, and an AWS profile can be chosen with `aws_profile`. The five arguments to keep out of that provider block are `base_url`, `auth_token`, `api_key`, `profile` and `organization_id`.